Each comment in the Claude Academy NDA (non-disclosure agreement) review example is meant to identify an issue, state its risk level and recommend alternative language. Reviews are also supposed to carry the right severity indicators, call out escalation triggers explicitly, pass a quality checklist before delivery, and rely on the firm's Standards Guide every time. All of these requirements are written into the custom instructions of the Claude Project.